**Do I need a new key and new headers to switch from the legacy Usage and Cost API to the analytics endpoints?**

Your credential stays, and so does the `anthropic-version` header. One header is new: the Usage and Cost Analytics API is in beta, so every request must carry `anthropic-beta: analytics-usage-cost-2026-08-24`. The legacy endpoints, `/v1/organizations/usage_report/messages` and `/v1/organizations/cost_report`, needed no beta header. The SDK and the `ant` CLI send it for you.

Several names also carry over unchanged:

- `starting_at` and `ending_at`
- The `[]` suffix on array parameters
- The pagination field names
- The token and cost field names
- The usage endpoint's bucket widths: `1m`, `1h`, and `1d`